A code-review bot on Claude Sonnet 5 asks another model for a second opinion on tricky pull requests, and it copies that opinion into a debug panel. The team plans to make Claude Opus 5.6 the main model and keep everything else.

The second opinion comes from the advisor tool, a beta feature, and two things about it need attention. First, a Claude Opus 5.6 request must name a supported advisor. The API rejects Sonnet models, Haiku models and Opus models before Claude Opus 5 in that role, so any such advisor has to be replaced.

Second, every supported advisor returns its advice encrypted. Code migrating from Claude Opus 4.8, 4.7 or 4.6, or from Claude Sonnet 5, must be updated wherever it reads the advice text. The bot's debug panel is that kind of code.